**First day with the Claude Console. Do I create the service account, issuer and rule one at a time before connecting a SPIRE workload?**

There is no need, since a wizard creates all three. Open the Workload identity page at `platform.claude.com/keys/workload-identity`, click **Connect workload**, and select **Custom OIDC**, which is the option for SPIFFE and SPIRE workloads. The wizard takes you through registering the federation issuer (for SPIRE, the OIDC Discovery Provider's URL), creating an Anthropic service account, and creating the federation rule that maps your workload's SPIFFE ID to that account. If you later prefer to send these settings to the Admin API, the values are identical to those you enter in the wizard.